Thirty seconds (`30000` ms) is how long the MCP Inspector allows for connecting to a server by default. A server that starts slowly can be given more through `connectionTimeout` in its catalog entry, where `0` turns the limit off and values over `2147483647` are clamped down to it. Limiting individual requests instead is the job of `requestTimeout`, also in ms. Tasks made with **Run as task** get a time to live of `60000` ms unless `taskTtl` says otherwise.